Reviewing a task or a project before acting on it is the stated purpose of the interactive views that open inline in a Claude conversation. Those views cover both tasks and projects from a user's Astravue workspace, and they are a feature described in the Claude marketplace listing of the Astravue App.